`user.interrupt` resolves a blocked subagent thread in Claude Managed Agents (beta) without sampling the model. This applies when the subagent's thread is blocked on `requires_action` with tool calls pending. The platform closes every one of those calls with an error tool result that reads "Tool execution was interrupted before completion. Please retry." It then emits `session.thread_status_idle`, the event meaning that the agent awaits input, a second time, now with `stop_reason: end_turn`.